The QA lead at a note-sharing startup wants to try the new Claude-account login before launch. Her plan is to invite the company's whole 40-person early-access list to click through it over the weekend.

That list is too long. Sign in with Claude, which is in beta, allows an app to be tested with up to 10 test users, so she needs to pick ten people at most. Testing comes after the OAuth app has been created in the Claude Console, the redirect URIs and client authentication are set up, and the sign-in button is on the login page. After testing, the developer verifies the app's domain and publishes the app for review by Anthropic. Those last two steps can be skipped if the organization has invoiced billing or the app is limited to its own organization.